**Questions about logging sessions and background tasks with the Python Agent SDK**

*What should a log row for a new background task contain?*
A background task is work tracked outside the main turn, and the Python Agent SDK announces it with `TaskStartedMessage`. Four fields are always set: `task_id`, `description`, `uuid` and `session_id`. Two more, `tool_use_id` and `task_type`, may be `None`.

*Can `task_type` separate a Monitor watch from a background Bash command?*
No. Both report `"local_bash"`. Subagents report `"local_agent"`, background MCP tool calls report `"mcp_task"`, and `"remote_agent"` is another value you may see.

*How are a task's tokens and timing recorded?*
Through `TaskUsage`, a TypedDict found in the `usage` field of `TaskProgressMessage` and, optionally, of `TaskNotificationMessage`. Its keys are snake_case and its values are integers:

```python
def usage_row(task_id, usage):
    return (task_id, usage["total_tokens"], usage["tool_uses"], usage["duration_ms"])
```

For a subagent, `total_tokens` reflects one API request: the latest on a progress message, the final one on a notification.

*The log groups rows by `session_id`. What changes after `/clear`?*
On Python Agent SDK 0.2.137 or later, a `ConversationResetMessage` marks the point where the conversation was replaced. Its `session_id` belongs to the old session, the one that was reset, so use it to close the earlier group. To open the next group, take `session_id` from the `/clear` turn's `ResultMessage`.

*Why not group by `new_conversation_id`?*
That field is an opaque identifier for the fresh conversation. It is separate from the new `session_id` and can't stand in for it.